A bike-tour operator in Paris has a Python SDK script that checks conditions each morning. On Claude Opus 5 it passed `tool_choice={"type": "tool", "name": "get_weather"}`, which returns a 400 error on Claude Opus 5.6 because forced tool use isn't supported there.

The migrated call switches to `auto`, turns on strict tool use, and names the tool in the prompt:

```python
client.messages.create(
    model="claude-opus-5-6",
    max_tokens=1024,
    tools=[{**tool, "strict": True} for tool in tools],
    tool_choice={"type": "auto"},
    messages=[
        {
            "role": "user",
            "content": "What is the weather in Paris? Use the get_weather tool.",
        }
    ],
)
```

The list comprehension marks every tool as strict, which is a shortcut for illustration. Real code should add `strict: true` only to custom tools whose `input_schema` fits the JSON Schema limitations. Claude Opus 5.6 might also skip the tool, so the script needs a path for responses with no `tool_use` block.